**`ant auth login`, environment variables, and stdin flags in `ant` 2.0.0**

`ant auth login` is one of three replacements for the removed `--api-key` flag in version 2.0.0 of `ant`, the Claude API CLI. The other two are the `ANTHROPIC_API_KEY` variable and `--api-key-stdin`. An authentication token has two routes: `ANTHROPIC_AUTH_TOKEN` and `--auth-token-stdin`. Either stdin flag reads standard input to the end, so the command has to get its request body from flags.

```bash
op read op://vault/anthropic/api-key | ant --api-key-stdin models list
```